**Writing a parser for Security posture attestations from the Compliance API. What values should I handle, and how do they differ?**

An attestation, a person's recorded statement about a control in claude.ai Security posture, takes one of three values:

| Label | Identifier | Meaning |
| --- | --- | --- |
| Completed | `completed` | The control is in place. |
| Accepted risk | `accepted_risk` | The control is not in place, and the organization accepts the risk. |
| Failed | `control_failed` | The control is not in place. |

Two of the three say the control is missing; what separates `accepted_risk` from `control_failed` is the organization's acceptance of the risk. Watch the spelling of the last one: the attestation value is `control_failed`, whereas `failed` is a control result.